**Finding active SEV-1 incidents and their follow-ups in Datadog**

A query of `state:active severity:SEV-1` picks out active SEV-1 incidents when passed as `query` to `GET /api/v2/incidents/search`. Once an incident's ID is known, its todo items come from `GET /api/v2/incidents/{id}/relationships/todos`. Postmortem links and similar attachments are read with GET or changed with PATCH on `/api/v2/incidents/{id}/attachments`. Expect possible shape changes: the datadog-api skill in Anthropic's claude-tag-plugins repository describes Datadog's incident API as unstable/beta.